**I put all my Claude Platform on AWS actions in a single Allow statement with a workspace ARN as the resource. A reviewer flagged `ListWorkspaces`. Why?**

`aws-external-anthropic:ListWorkspaces` is scoped to the account, not to a workspace. On Claude Platform on AWS, specifying a workspace ARN for an account-scoped action has no effect, so the action needs an Allow statement whose resource is `"*"`. Split your statement in two:

```json
[
  {
    "Effect": "Allow",
    "Action": ["aws-external-anthropic:GetWorkspace"],
    "Resource": "arn:aws:aws-external-anthropic:*:*:workspace/*"
  },
  {
    "Effect": "Allow",
    "Action": ["aws-external-anthropic:ListWorkspaces", "sts:TagGetWebIdentityToken"],
    "Resource": "*"
  }
]
```

Actions such as `GetWorkspace` and `CreateInference` stay with the workspace ARN. The `"*"` statement is also a fitting place for `sts:TagGetWebIdentityToken`; callers need `sts:GetWebIdentityToken` granted as well.